**I run a small team and we lean on goals and sections in Asana quite a bit. From what I gather, the Asana plugin for Claude Code handles those too and isn't limited to making tasks. Have I got that right?**

You have it right. Goal updates and section management are both among the key capabilities that the marketplace listing names for the Asana plugin. The others are task creation and management, project tracking and status updates, user and team organization, and typeahead search. Beyond that list, the plugin lets Claude Code manage assignments and search across Asana workspaces.